`user_ids[]`, `period[]`, and `q` are filters on the Claude apps gateway endpoint `GET /v1/organizations/spend_limits/effective`. The repeatable `user_ids[]` picks principals by OpenID Connect (OIDC) `sub`. The repeatable `period[]` keeps `daily`, `weekly`, or `monthly` rows. `q` matches a substring, ignoring case, against the OIDC `sub`, the last-seen email, and the last-seen display name. Values for `q=` and `user_ids[]=` are part of the GET query string, so a proxy or load balancer in front of the gateway records them in its access logs.

```
GET /v1/organizations/spend_limits/effective?q=robin&period[]=daily&period[]=monthly
```